# `client.beta.skills.versions`: `create` and `list` (Anthropic Python SDK)

`client.beta.skills.versions` is the beta resource in the Anthropic Python SDK that manages the versions of a skill. Its `create(skill_id, **params)` method calls POST /v1/skills/{skill_id}/versions and returns a `BetaSkillVersion`. Its `list(skill_id, **params)` method calls GET /v1/skills/{skill_id}/versions and returns a `SyncPageCursor[BetaSkillVersion]`. Both signatures put `skill_id` first, followed by the request parameters as keyword arguments.

```python
# client is the SDK client; params holds request parameters
version = client.beta.skills.versions.create(skill_id, **params)   # BetaSkillVersion
page = client.beta.skills.versions.list(skill_id, **params)        # SyncPageCursor[BetaSkillVersion]
```